For a university observatory's telescope-control assistant, a student wrote a function finder of her own. To format its output, she copied a block from a logged response in which Anthropic's hosted lookup had run, typed `tool_search_tool_result`.

She copied the wrong shape. On the Claude API, `tool_search_tool_result` is the server-side format used internally by the built-in tool search tool. A custom client-side search is a normal tool, so Claude's call to it is always answered with a standard `tool_result`, sent in a user message. Its `content` array holds `tool_reference` blocks, each naming one discovered tool, and `tool_use_id` is the ID of Claude's call:

```json
{
  "type": "tool_result",
  "tool_use_id": "toolu_your_tool_id",
  "content": [{ "type": "tool_reference", "tool_name": "slew_telescope" }]
}
```

As long as `slew_telescope` is defined in the request's top-level `tools` parameter, the API expands the reference into the full definition before showing it to Claude.